# Single-Tenant AI in Security Monitoring: The Panther Architecture

A single-tenant deployment gives each customer its own separate instance of a service. Panther, a security monitoring platform for the cloud, delivers Claude through Amazon Bedrock on this model. Founder Jack Naglieri called privacy and Panther's single-tenancy nature "the biggest thing" in the decision to use Bedrock, a decision driven by security and privacy. As Anthropic's case study describes it, a customer's security data remains in its own AWS environment. The data never crosses the public internet and is never exposed to shared infrastructure.

The unit of isolation is the AWS account. According to CEO William Lowe, every new Panther instance deploys in an AWS account of its own, which provides true isolation while security controls stay consistent. He noted that "Accessing the service through account-level integration really speeds things up."

The case study lists what each customer gains from the arrangement. Data is completely isolated within the customer's AWS environment. The platform integrates directly with existing AWS security tools and services. Customers have granular control over data handling for compliance requirements, and they reach Claude's capabilities through secure proxy access without exposing sensitive data.

The agents' work also takes place inside this boundary. Lowe said: "Our AI agents triage alerts, write queries, summarize context, and add compliance-ready comments within the customer's own trusted environment." He attributed faster response times, less manual toil and stronger security outcomes to this way of working.